**Scope of the Claude Console Members page**

The Members page in the Claude Console (platform.claude.com/settings/members) is where an organization Admin invites people to the overall Console organization. Its invitation steps apply at that organization level. Work inside one specific Console Workspace follows separate instructions, which the Claude Help Center gives in the article "Create and manage Workspaces in the Claude Console."